**Q: I answered all the Public Company questions in the corporate-legal setup, so the public company skills should be usable right away, yes?**

Not according to the setup skill. The cold-start-interview skill in Anthropic's claude-for-legal corporate-legal plugin closes, for users with that module active, with this message: "Public Company skills are coming in a future release — the practice profile section is ready to populate when they ship." The practice profile is the plugin's config file, and the interview does write your answers under its `## Public Company` heading. By contrast, the same closing summary describes the M&A, Board & Secretary and Entity Management skills as available now.